**Q: I have a job that watches the Claude Compliance API for `age_verified` events. It finds old ones but nothing new. Did my filter break?**

Your filter is probably fine. The `age_verified` activity type, which recorded that a user's age was verified, is retired. The feed at `GET /v1/compliance/activities` no longer records age verifications, so no new activities of this type will arrive.

The older entries you see are also expected, because activities of this type that were recorded earlier are still returned. A request like the one below yields only that historical data:

```
GET /v1/compliance/activities?activity_types[]=age_verified
```